Sofia has one nightly script that calls Claude Code to summarize test failures, and she wants that run to refuse anything needing approval. She considered changing her personal settings, but she also works interactively in the terminal and VS Code, where she wants to be asked.

The setting `permissions.denyInsteadOfPrompting` (Claude Code v2.1.319 or later), which denies calls that would otherwise prompt, reaches widely. It applies in `-p` runs, interactive terminal sessions, the VS Code extension, local sessions and SSH sessions in the Desktop app, subagents, and agent teams. Putting it in `~/.claude/settings.json` would therefore remove prompts from her daytime work too.

For a single non-interactive run, she passes `--permission-prompts none` with `-p` instead:

```bash
claude -p "Summarize the test failures" --permission-prompts none
```

That denies what would prompt in that run only, and her other sessions keep asking as before.